`limit` and `offset` are the two pagination fields that the mcp-builder skill's Node/TypeScript guide (anthropics/skills repository) gives to MCP tools that list resources. `limit` is the maximum number of results to return, an integer from 1 to 100 that defaults to 20. `offset` is the number of results to skip, an integer of at least 0 that defaults to 0. The guide covers v1 of `@modelcontextprotocol/sdk`, for projects already on v1, and writes both fields in Zod.

```typescript
const ListSchema = z.object({
  limit: z.number().int().min(1).max(100).default(20),
  offset: z.number().int().min(0).default(0)
});
```